`/cwc-setup` is a Claude Code command defined in `agent-battle/.claude/commands/cwc-setup.md` in the anthropics/cwc-workshops GitHub repository. It sets up the stack for Agent Battle, a workshop demo in which a Claude Managed Agent drives a local Minecraft bot. The stack consists of the dependencies, the Minecraft server, the bot and the relay. The command tells Claude to bring a participant from a fresh clone to `▸ ready` "with no manual debugging on their part" and to be adaptive, because every machine is a little different.